**Hi! I picked Auto for my task and the app bounced me back, saying Auto isn't available. A coworker's message says "Automatically approve" instead. Did we break something?**

In Claude Desktop on third-party (3P), `Auto isn’t available for this task. Switched to Manual.` and `Couldn’t switch to Auto.` mean that Claude Code can't run Auto mode for that task. One possible reason is that the model selected for the task doesn't support Auto mode. Choose a model that does support it, and then pick **Auto**.

Your coworker's wording is the same kind of message: some installs still show `Automatically approve` and `Manually approve` in these texts.